**Q: Can Terraform tell me who created, changed or archived an Anthropic service account?**

It can, through three read-only String attributes on the Anthropic Terraform provider's `anthropic_service_account` data source. `created_by_actor_id` identifies the actor that created the service account, `updated_by_actor_id` the actor that last updated it, and `archived_by_actor_id` the actor that archived it. Each holds a tagged ID, meaning an ID with the prefix `user_` or `svac_`. A service account is a named non-human identity within your organization, and you look it up by its ID:

```hcl
data "anthropic_service_account" "example" {
  service_account_id = var.service_account_id
}

output "created_by" {
  value = data.anthropic_service_account.example.created_by_actor_id
}
```

`updated_by_actor_id` covers only the most recent update.